Something inside a long-running agent session at a film-festival scheduling service takes too long, and the developer can't tell which step. His traces, set up in code through the Anthropic SDK, list the requests his program sent and nothing of the agent's individual turns.

This is the expected limit of OpenTelemetry SDK tracing for Claude. On its own it shows Messages API requests and Sessions API requests. It does not show each model run within a request, and it does not show Managed Agents turns. Both of those come from API tracing.

The fix is to add a destination in the Claude Console or with the Admin API, which takes the Admin permission. API tracing works on the Claude API, Claude Platform on AWS, and Claude Models on Google Cloud (Anthropic managed). Keeping SDK tracing on puts a request's SDK and API spans in one trace.